**Briefing: channel-level VOD operations in the Zoom plugin's Events reference**

**What the file is.** The partner-built Zoom plugin for Claude, kept in Anthropic's knowledge-work-plugins repository on GitHub, carries a Zoom Events API reference at `skills/rest-api/references/events.md`. The file says that it mirrors the official Zoom API Hub OpenAPI document for the Events product area, and it gives `https://api.zoom.us/v2` as the base URL. Among its tags, Video On-Demand (VOD) has nine operations, Tickets has five, Video On-Demand Registrations has four and Videos has two.

**Working with one channel.** The path `/zoom_events/hubs/{hubId}/vod_channels/{channelId}` identifies a single VOD channel within a hub. Its details come from GET (`getVODChannelDetail`). PATCH updates the channel (`UpdateVideoChannel`), and DELETE deletes it (`DeleteVODChannel`).

**Channel actions.** Appending `/actions` gives the endpoint summarized as "VOD channel actions". It is called with POST and has the operation ID `vodChannelActions`.

```
POST /zoom_events/hubs/{hubId}/vod_channels/{channelId}/actions
```

**Registrations.** Appending `/registrations` reaches two operations from the Video On-Demand Registrations tag. `ListVODRegistration` lists the channel's registrations, and `VODTicketRegistration` makes a VOD channel registration.

```
GET  /zoom_events/hubs/{hubId}/vod_channels/{channelId}/registrations
POST /zoom_events/hubs/{hubId}/vod_channels/{channelId}/registrations
```

**Naming.** The operation IDs do not follow one pattern. Some begin in lowercase, such as `getVODChannelDetail` and `vodChannelActions`, and others begin with a capital, such as `DeleteVODChannel`. The channel update operation uses "Video" where its neighbours use "VOD", so its exact ID is `UpdateVideoChannel`.